A news-digest company keeps two Terraform folders, one for organization settings and one for agents, only because each needs a different sign-in. The workspace already exists, and the team would like a single configuration.

Given an existing workspace, the beta Anthropic Terraform provider on the Claude API handles both kinds with two provider blocks. The second carries an alias, `organization_id` and a `profile` naming the organization-level profile, such as `admin` from an `org:admin` login:

```hcl
variable "organization_id" {
  type = string
}

provider "anthropic" {
  organization_id = var.organization_id
}

provider "anthropic" {
  alias           = "admin"
  organization_id = var.organization_id
  profile         = "admin"
}
```

Every organization resource and data source then sets `provider = anthropic.admin`. Claude Managed Agents resources, such as `anthropic_beta_agent`, stay on the block without an alias.